A report for executives, a set of negotiation materials, an internal regulation or a legal document can be drafted directly within Claude, using answers from legal research as the basis. This step comes after the research: the user first gets answers drawn from a Japanese legal database and then writes the document from them. The answers come from Legal Brain Agent, the legal-specialized AI agent developed by Bengo4.com and listed on the Claude marketplace.